**Choosing how to review Claude's work in Claude Code fullscreen rendering**

The Claude Code CLI's fullscreen rendering mode (a research preview, enabled with `/tui fullscreen`) offers several ways to look at a session. The right one depends on what you want to see.

**You want to follow code edits as they happen.** Run `/diff`. In fullscreen rendering it opens a panel beside the conversation, so the changes accumulate in view while Claude keeps working.

**You want less on screen.** Run `/focus`. The view shrinks to three things: your last prompt, a one-line summary of tool calls with edit diffstats, and the final response. This choice persists across sessions, so it is still active the next time you start Claude Code. A second `/focus` turns it off.

**You remember a word and need to find where it appeared.** Press `Ctrl+o` to enter transcript mode, the reading view that alternates with the normal prompt, and then press `/` and type the word. `Enter` accepts the search. `Esc` abandons it and puts you back at the scroll position you had. The `n` and `N` keys step to the next and previous match, and they work once the search bar has been closed.

**You would rather read the conversation in your own editor.** From transcript mode, press `v`. Claude Code writes the conversation to a temporary file and opens that file in `$VISUAL` or `$EDITOR`.

Both `/` and `v` belong to transcript mode, so `Ctrl+o` comes first. `/diff` and `/focus` are commands that you run from the prompt.